To fetch the detail of a Zoom user's meeting template, an integration calls GET `/users/{userId}/meeting_templates/{meetingTemplateId}`. Meeting summary templates come from a different path, GET `/users/{userId}/meeting_summary_templates`. A user's collaboration devices are listed at `/users/{userId}/collaboration_devices`, and one device's detail is at `/users/{userId}/collaboration_devices/{collaborationDeviceId}`. GET is the only method shown for each of these four paths in the Zoom Users API reference of the Zoom plugin for Claude in anthropics/knowledge-work-plugins.